Nested objects, arrays and descriptions in a raw JSON schema all have a worked Java example for Claude's structured outputs, the feature that constrains a response to a schema sent with the request. Developers using the Claude Java SDK can find it on GitHub in `anthropics/anthropic-sdk-java`, among the examples under `anthropic-java-example`. The file to open is `StructuredOutputsRawExample.java`.